Suppose a browser agent passes `model="claude-opus-5-6"` to the Python tool runner and has to run on Microsoft Foundry. Azure hosting does not fit, since Claude Opus 5.6 is missing from its list for the beta browser and computer use SDK toolsets. The same gap applies to every Claude Fable model and every Claude Mythos model, in TypeScript as well as Python. All of them are listed through the Messages API on Microsoft Foundry (hosted on Anthropic).